**False alarms and false all-clears in preserved-thinking tests**

A replay test for preserved thinking resends captured Claude API requests to see whether their `thinking` blocks still match the `system` prompt, tools and messages that preceded them. The check runs on Claude Fable 5.2, Claude Mythos 5.2, Claude Fable 5.1, Claude Mythos 5.1, Opus 5.5+, Sonnet 5.5+ and Claude Haiku 5.5. A badly set up test can mislead in either direction.

**False alarm: every request shows `tool_set_changed`.** Someone stripped a tool from the capture so that it could not be called. The tool set belongs to the compared prefix, and one missing tool is enough to break all the requests. Restore the `tools` array and set `tool_choice` to `none`, a field the comparison ignores.

**False all-clear: token counting returns 200.** With `thinking.block_binding.prefix_mismatch_behavior` set to "drop_block", `/v1/messages/count_tokens` accepts a request whose replayed block fails the check. The block is left out of the returned count, and the status is still a success. The 400 appears only in `error` mode.

**False all-clear: CI passes on exit code 1.** The replay script `drop_block_probe.py` exits 0 when nothing broke, 1 when a conversation was inconclusive, and 2 when at least one broke. The values aren't a severity scale, and the build should stop on anything other than 0:

```text
python3 shared/preserved-thinking-migration/drop_block_probe.py captures/ --yes --json probe.json || exit 1
```

That command is a billed replay. The same digit means something else from `prefix_diff.py`, the script that compares consecutive requests: there, 1 reports a mismatch or a chain break.